**We plan to score our Claude support agent with one overall "did it help?" rating per chat. Good enough?**

A single score can hide which part went wrong, because one support chat bundles several different tasks: question answering, information retrieval and taking action on requests. Anthropic's customer support agent guide advises breaking your ideal customer interaction into every task you want Claude to perform, and doing so before you start building.

That list pays off in two ways. It ensures you can prompt and evaluate Claude for each task, and it shows the range of interactions to account for when writing test cases. In the guide's car insurance example, the groups are greeting and general guidance, product information, conversation management and quote generation.